An online retailer's experiments team keeps getting throttled during load tests. Fatima, the platform engineer, wants to see the ceilings that apply to that one team's area and adjust one of them from a script.

Workspace rate limits in the Anthropic Python SDK live under `client.organization.workspaces.rate_limits`. Fatima starts with `list(workspace_id, **params)`, which sends GET /v1/organizations/workspaces/{workspace_id}/rate_limits and returns `SyncPageCursor[WorkspaceRateLimit]`. She then changes a limit with `update(rate_limit_id, *, workspace_id, **params)`, a POST to /v1/organizations/workspaces/{workspace_id}/rate_limits/{rate_limit_id} that returns a `WorkspaceRateLimit`.

The two signatures treat the workspace differently. In `list`, `workspace_id` is the first argument. In `update`, the rate limit's ID comes first and `workspace_id` is keyword-only, so it must be written out by name.

```python
# client is the SDK client; params holds the request's parameters
limits = client.organization.workspaces.rate_limits.list(workspace_id)
updated = client.organization.workspaces.rate_limits.update(
    rate_limit_id, workspace_id=workspace_id, **params
)
```